A game studio feeds entire quest scripts, often more than 100,000 tokens per prompt, to Claude Haiku 5.5 to check story continuity. The requests are set to run only on US infrastructure. The developer estimating costs assumes she pays either the extra for long prompts or the extra for US processing, whichever is larger.

Both apply. On the Claude API, `inference_geo: "us"` is the data residency setting that keeps inference on US-based infrastructure, and it is priced at 1.1x the standard rate. Claude Haiku 5.5 has higher long-context prices for prompts over 100,000 tokens, and the 1.1x multiplier applies to those higher prices too. For each oversized script, she should take the long-context price and multiply it by 1.1. Requests sent with `inference_geo: "global"` carry no such multiplier.